When a platform constraint and a skill's wording disagree, the Claude for Manufacturing plugin sides with the constraint. The conflict arose because skills said a run "updates the maintenance panel," "updates open corrective actions" or "attaches the NCR and the 8D," language that reads as writing into an outside system. The binding rule in `artifact-style.md`, which keeps Microsoft 365 read-only by default, said otherwise. Resolving that clash in favour of the rule is the reason the shared file `command-center.md` exists.